Dev looks after the software for his family's small print shop. Reading about the bookkeeping add-on that his sister wants to use with Claude, he is puzzled: it promises a long list of jobs, yet only two entries appear in its tool list. That is how the SuperBooks connector is built. It serves Claude two tools:

```
search_tools
execute_typescript
```

According to the SuperBooks listing in the Claude marketplace, Claude reaches the bookkeeping operations through these two. Those operations include listing transactions, finding overdue invoices, drafting an invoice, matching a receipt to a transaction, tracking time and pulling reports such as profit & loss. So `search_tools` and `execute_typescript` are the route to the operations, and the short tool list does not mean that only two tasks are possible.